# Decision guide: do you need `CLAUDE_CODE_PROPAGATE_TRACEPARENT`?

While its beta tracing feature is active, Claude Code can hand W3C trace context to what it calls: model endpoints, MCP servers reached over `http` or `sse`, and local commands. The receiver can then contribute spans to Claude Code's trace. Whether that happens by default depends on how you reach the model.

**You call the Anthropic API directly.** No extra variable is needed. Model requests from your conversation and from subagents carry a `traceparent` header holding the context of the `claude_code.llm_request` span.

**You use Claude Platform on AWS.** Check `ANTHROPIC_AWS_BASE_URL`. When it is unset, model requests get the header automatically. When it is set, add `CLAUDE_CODE_PROPAGATE_TRACEPARENT=1`.

**You use Amazon Bedrock, Google Cloud's Agent Platform or Microsoft Foundry.** Model requests get the header only after you set `CLAUDE_CODE_PROPAGATE_TRACEPARENT=1`.

**You want an MCP server's spans in the trace.** For `http` and `sse` requests, the default depends on `ANTHROPIC_BASE_URL`. Claude Code sends `traceparent` only if that variable is unset or names the Anthropic API.

**`ANTHROPIC_BASE_URL` names a proxy.** Find out whether the proxy accepts headers it doesn't recognize. If it does, one setting passes trace context to model requests, `http` and `sse` MCP requests, and local commands:

```bash
export CLAUDE_CODE_PROPAGATE_TRACEPARENT=1
```